`bash`, if an agent on Claude Managed Agents (beta) keeps it, needs its own permission policy alongside the environment's network limits. The environment allows or blocks hosts and does not look at operations, so uploads such as `git push` can go to an allowed host. The tool's policy is set with `permission_policy` (Java, PHP: `permissionPolicy`; C#, Go: `PermissionPolicy`), the per-tool setting for approving risky actions.